Tomás, a data analyst, spoke a careful paragraph to Claude Code about a broken report query, then stared at his notes for a while. When he looked up, the recording indicator was gone and Claude had not replied. He feared he would have to repeat everything.

Nothing was lost. In the tap mode of Claude Code CLI voice dictation, which starts and stops recording with taps of `Space`, a recording that stops by itself leaves the dictated words in the prompt unsent. The footer explains why, in the part of its message that starts with `dictation stopped`. For a long pause like his, it reads `dictation stopped after 1m with no new words`.

To send the paragraph as it stands, Tomás presses `Enter`. If he hasn't edited the words, he can also resume recording and add to them.